**Don't I need an admin to approve my Claude plugin before I can give it to a couple of teammates?**

No. Sharing a Claude plugin with specific people through **Share** needs no Owner, and nothing gets published or reviewed along the way. You hand it to the people you name yourself. Two conditions apply: you must be on a Team or Enterprise plan, and the plugin must be one you created or uploaded. You may be thinking of the other route, publishing to your organization's library, which is where an Owner decides who can find and install the plugin.